**Any example of administrative staff at Syracuse saving time with Claude?**

Jeff Rubin gave one in Anthropic's customer Q&A on Syracuse University, where he is Senior Vice President and Chief Digital Officer. One of the university's budget planning officers told Rubin's team that work which used to take him hours now took minutes with Claude. A colleague of Rubin's asked the officer whether he had gone home early as a result. The officer said no, he got more work done. The story is Rubin's retelling, and he brought it up just after saying that AI lets students who want to learn do so faster.